Sending a request is the event that starts a count of up to 28 days for the encrypted record of that request. The record holds prompts, responses, and model reasoning in Anthropic's encrypted format, kept in the customer's own bucket. Enterprise Frontier Safeguards (EFS), available in beta, calls this content Sealed Safety Data, and it calls the time measured from the request the retention period.